A scheduled job at a parent company might loop over its enrolled child organizations and verify each one's Access Transparency transparency log, the beta tamper-evident event record behind Anthropic's Compliance API. On every pass the job changes two things: the `organization_id` value that names the child, and the verification state it loads and saves for that child. Each pass counts as a separate verification. The credential can stay the same for the whole loop, provided it is a parent-organization key.